**Can the Claude API discard invalid thinking blocks for me after I prune screenshots?**

*I'd rather not filter them by hand in my computer use loop.*

It can, through a beta feature. On a model with preserved thinking, removing a screenshot invalidates later thinking blocks. To have them dropped, send the `thinking-binding-controls-2026-08-01` beta header, set `thinking.type` to `"adaptive"`, and set `thinking.block_binding.prefix_mismatch_behavior` to `"drop_block"`. The request body's `thinking` part looks like this in JSON:

```json
{
  "thinking": {
    "type": "adaptive",
    "block_binding": {
      "prefix_mismatch_behavior": "drop_block"
    }
  }
}
```

This is not a one-time switch. Include the header and both settings on the first pruned request, then keep including them on all requests that follow it.